Hardcoding a root directory into an MCP server can be avoided by asking the host for the directories that the user approved. This matters especially for MCPB local servers (local stdio servers bundled with their runtime), according to the server-capabilities reference in the `build-mcp-server` skill. The query depends on the client: one that doesn't offer the capability leaves the server to use a config environment variable as its fallback. The feature is named roots, and the client capability it needs is `roots: {}`.